While building mock replies for a test suite, a QA engineer reaches a nested object called `container` and needs realistic values for it. His team's application calls the Claude Messages API (`POST /v1/messages`), and Anthropic's example HTTP 200 response gives him a shape to copy:

```json
"container": {
  "id": "container_011CpZohnwH4vuy7gazohgSP",
  "expires_at": "2019-12-27T18:11:19.117Z",
  "skills": [
    {
      "skill_id": "pdf",
      "type": "anthropic",
      "version": "latest"
    }
  ]
}
```

The object has three members: an `id` that starts with `container_`, an `expires_at` timestamp, and an array named `skills`. Each entry in `skills` has a `skill_id`, a `type` and a `version`, and the example entry uses `"pdf"`, `"anthropic"` and `"latest"` for them. His fixture should place `container` at the top level of the response, next to `content` and `usage`, and keep the `container_` prefix distinct from the `msg_` prefix of the message's own `id`.